# How the Claude API caches tool definitions

Prompt caching in the Claude API lets a request read an unchanged prefix from cache instead of reprocessing it. The prefix is ordered `tools` → `system` → `messages`. A breakpoint, written as a `cache_control` marker, shows how far the cached prefix extends.

Tool definitions come first in that order. To cache them, add `"cache_control": {"type": "ephemeral"}` to the final tool in the `tools` array, next to its `name`, `description` and `input_schema`:

```json
{
  "tools": [
    {
      "name": "get_weather",
      "description": "Get the current weather in a given location",
      "input_schema": {
        "type": "object",
        "properties": { "location": { "type": "string" } },
        "required": ["location"]
      }
    },
    {
      "name": "get_time",
      "description": "Get the current time in a given time zone",
      "input_schema": {
        "type": "object",
        "properties": { "timezone": { "type": "string" } },
        "required": ["timezone"]
      },
      "cache_control": { "type": "ephemeral" }
    }
  ]
}
```

The single marker on `get_time` covers `get_weather` as well, because everything from the first tool through the breakpoint is cached.

The ordering also explains invalidation. A change at one level discards the cache for that level and for every level after it. Editing a tool definition touches the first level, so the tools, system and messages caches are all lost. Turning web search or citations on or off costs less: it invalidates the system and messages caches.

An application that needs more tools as a conversation develops can avoid editing the prefix. Tools marked with `defer_loading` stay out of the system-prompt prefix. When Claude finds one through tool search, its definition is appended inline to the conversation history as a `tool_reference` block, and the cached prefix remains as it was.